A public library's app has an agent assemble themed reading lists as documents. The developer sends the goal with its checklist, then wonders whether the agent is waiting for a "go ahead" message before it begins.

It is not waiting. In Claude Managed Agents (beta), the goal is an outcome, delivered as a `user.define_outcome` event with a `description` and a required `rubric`. The agent starts working on receipt, and the `description` is the task it works toward. A line such as "Compile a 20-title reading list on polar exploration" already says what to do, so no `user.message` should be sent as a kickoff.

One exception applies. An outcome worded generally, such as "fixes the reported bug", does not carry the input it depends on. In that case the `user.message` with the input goes first and the outcome second, together in one `initial_events` array.